Aiko's company hosts its code on an internal git server and wants Claude's coding sessions to have as little reach into GitHub as possible. She has blocked GitHub's addresses but knows some access comes by way of Anthropic.

To limit that access, she sets up every runner in the environment the same way: registered through the self-hosted Agent Proxy (public beta), and without Anthropic-managed git, which is the git access that claude.ai sets up for a session. Registering through the proxy is the default for a runner that has the proxy's address, so she leaves `--no-agent-proxy-session-tokens` off.

On those runners, Claude's calls to the built-in GitHub tools (names starting with `mcp__github__`) fail, with one exception: calls that start or stop watching a pull request. This narrows GitHub access for Claude Code sessions rather than removing it entirely.